A parser at a pet-food subscription company throws an error whenever a human sign-off arrives for the single sign-on item. Its author had assumed that people vouch only for settings that software cannot check.

Security posture, the claude.ai page that measures Claude settings against Anthropic's recommended controls, does not work that way. The sign-off is an attestation: a person's recorded statement of how the organization stands on a control, which is different from the outcome of a check. Most controls can carry one. That includes automatic controls like `sso_enabled`, whether their check passes or fails.

The parser should accept attestation activities from the Compliance API's Activity Feed for automatic controls as well as manual ones, and store them as human statements with a value of `completed`, `accepted_risk`, or `control_failed`. It should not record them as evidence that a check ran.